**Letting an orchestrator check that a Claude Agent SDK container is alive**

An orchestrator, the system that manages a container's lifecycle, needs an address it can probe to confirm that the agent's server is up. Each host has its own mechanism: Kubernetes uses a `livenessProbe`, Docker Compose uses `healthcheck:`, and Modal offers health checks. For the Python Claude Agent SDK agent deployed in the Claude Cookbook's "Hosting your agent" notebook, all three mechanisms share one target. The notebook's HTTP server, `server.py`, already includes it as `GET /health`.